# Why MCP Group Governance Is Structured the Way It Is

The Model Context Protocol community organizes collaboration in Working Groups (WGs), which produce SEPs, implementations and code, and Interest Groups (IGs), which host discussion and gather requirements. SEP-2149, a Final process proposal created 2025-01-15 and preserved as a record of the design as accepted, sets the governance for both and gives reasons for its main choices.

**Fixed rules, separate charters.** Decision-making, membership tiers and escalation are the same for every group and live in the governance rules. Scope, the leadership roster and deliverables are defined by each group in its charter. The split keeps groups from drifting apart on process by accident and leaves flexibility where it matters.

**One framework for two group types.** WGs and IGs differ in purpose, yet both need leadership, meeting requirements, communication channels and escalation paths. A single framework supplies consistency and also spells out where IGs carry less: they have no formal decision authority, no deliverables tracking and no quarterly reporting.

**A standard template.** Four benefits are given for using one charter structure. Every group has to address the critical governance questions. Community members can more easily understand how any group operates. Forming a new group takes less overhead. Explicit documentation creates accountability.

**Tiers of participation.** Different levels of engagement meet different needs. Observers can learn with no commitment. Participants can contribute without taking on the full responsibilities of a WG Member. WG Members accept accountability and receive decision rights, a tier that applies primarily to WGs. Leads, in WGs, and Facilitators, in IGs, provide operational continuity.